Lamar, a procurement analyst, gets accurate vendor spreadsheets from Claude, then spends an hour polishing each one before executives see it. His prompts list what to compare and say nothing about how the file should look. Adding specific design language addresses this, because such cues push Claude toward stronger execution than its default output. Claude Academy's vendor-comparison prompt closes with a design standard: "This spreadsheet should be extremely well-designed. Think: professional not playful, expert-grade execution, and surgical precision and craft." Lamar can append those lines to his request when he uploads proposals to the chat. To assess the result, he should open the downloaded Excel file, since the chat preview shows only basic structure.